**Review comments on a refusal detector for a Claude API chat backend**

This Python helper was submitted for a backend that calls `claude-sonnet-5-5` through the Messages API. `message` is the parsed JSON body of a 200 response.

```python
def was_refused(message):
    if not message["content"]:
        return True
    details = message["stop_details"]
    return details is not None and details["category"] is not None
```

**Comment 1: empty `content` covers only one case.** A refusal that arrives before any output has empty `content`. One that arrives partway through holds the blocks produced up to that point, so the first test misses it. Those blocks are incomplete and have to be discarded rather than shown as an answer.

**Comment 2: a `null` category is still a refusal.** When the refusal maps to no named category, `category` and `explanation` are both `null`, and they stay that way; the value isn't a placeholder. The second test would report such a response as fine.

**Comment 3: use the right field for each job.** `stop_reason` detects the refusal. `category` is meant for code, provided unfamiliar values are accepted. `explanation` is display text, so matching on its wording is out.

The revised version:

```python
def handle(message):
    if message["stop_reason"] != "refusal":
        return {"refused": False, "content": message["content"]}
    details = message["stop_details"]
    return {
        "refused": True,
        "content": [],  # partial blocks are dropped
        "category": details["category"],
        "display_text": details["explanation"],
    }
```

**Comment 4: keep the check on the success path.** A refusal is an HTTP 200 response, so an error handler never sees it. The backend's rate-limit accounting should include it too: a refused request counts against rate limits whether it produced output or not.